**Getting CI results or chat messages into a session**

A developer who wants a Claude Code session to receive a CI result or a chat message is dealing with an external event. Cross-session messaging is not the fit for this, because it delivers text that one Claude Code session writes to another, such as a summary of a breaking change or the status of a test run in another terminal. For events that come from outside and need to be pushed into a session, the feature to use is Channels.